Ingrid is wiring up a travel-comparison agent. The next dozen steps all belong on the hotel page, but the flight page is the one currently in front, and she would prefer not to name the hotel page on every step.

The Claude Messages API browser toolset has a `switch_tab` tool for this. Its input, `BrowserSwitchTabInput`, has one required field, the string `tab_id`, which identifies the tab to switch to. The tool makes that tab the active tab, and the active tab is the one that actions without a `tab_id` apply to. With a made-up identifier for the hotel page, the input is:

```json
{ "tab_id": "hotel_tab" }
```

After that call, a `scroll` or `get_page_text` action that omits `tab_id` acts on the hotel page instead of the flight page.